People who read eval scores for an application built on the Claude API need to know how far those numbers carry over to live use. The answer depends on whether the test cases look like the requests real users send. Setting a few cases beside production traffic shows any clear mismatch, and that mismatch should be named before the results are presented so readers can adjust their confidence. In the eval health checklist for Claude Platform, this comparison is the realistic distribution check.